**Optional agent fields in Claude Managed Agents, grouped by JSON type**

Beyond the required `name` and `model`, an agent object (the persisted configuration at `/v1/agents`) has seven optional fields. Sorting them by type makes them easier to remember: two strings, three arrays and two objects.

**Strings.** `system` carries the system prompt. `description` describes the agent. They are distinct top-level fields, and either can be omitted.

**Arrays.** `tools` can include the agent toolset, an MCP toolset and custom tools. `mcp_servers` lists MCP server connections, so MCP touches two fields: the toolset belongs in `tools` and the connection in `mcp_servers`. `skills` lists skill references, up to a maximum of 500.

**Objects.** `multiagent` is the place for subagents, dynamic workflows and the advisor. `metadata` stores whatever key-value pairs the developer chooses.

As an exercise, place each need of an inventory assistant in its field.

- It should answer in a terse tone. That instruction is part of the prompt, so it goes in `system`.
- Colleagues want a sentence explaining what the agent does, which suits `description`.
- The agent connects to a warehouse MCP server, an entry for `mcp_servers`.
- A custom stock-lookup tool joins `tools`.
- Forty skills fit in `skills`, well under the cap.
- Delegating work to subagents is configured in `multiagent`.
- An owner label goes in `metadata`.

The string fields and the label look like this in a request body:

```json
{
  "name": "Inventory assistant",
  "model": "claude-opus-5-6",
  "system": "Answer tersely.",
  "description": "Answers stock questions.",
  "metadata": {"owner": "logistics"}
}
```